**Q: Honestly, I'd rather keep the memo short and leave out the designs we rejected. The numbers are in the table if anyone cares. Is that acceptable under the trade-study-report skill?**

It isn't. The trade-study-report skill in Claude for Manufacturing warns that an option which simply disappears from the decision memo with no stated reason invites the review to re-litigate a question that the skill already answered. Pointing people to the table doesn't meet the standard, since a reviewer scanning the memo should be able to tell why each non-winning option lost without re-deriving it from the table. Each one therefore appears with its cause: the constraint that disqualified it, the finding that it never won under any plausible weighting, or the weightings under which it does win.